Who gets to end someone's part in a trial, and which side effects should trigger it? Dr. Okafor, a cardiologist leading her first study, needs her protocol to answer both questions. The NIH/FDA clinical trial protocol template used by the clinical-trial-protocol skill in Anthropic's anthropics/healthcare repository covers them in Section 7. It names two routes out: participants may withdraw voluntarily, or the principal investigator (PI), the role Dr. Okafor holds, may discontinue a participant from the study. The template also says the protocol should state which adverse events would result in discontinuation of the study intervention (the drug, biologic or device being tested) or in participant discontinuation/withdrawal. She writes those adverse events into the subheadings, such as 7.1 and 7.2, since no text goes directly under the Section 7 heading.